**Why does my colleague see a secret references option on the connector form when I don't?**

*We both work on our self-hosted Agent Proxy setup, but only she gets the checkbox on claude.ai. What controls it?*

Saving a secret reference, a `secret:<id>` pointer to a value kept on the proxy's side, needs the **Use secret references from your self-hosted agent proxy** checkbox on the custom connector form. The form shows it under these conditions:

* You have permission to manage your whole organization, which is wider than the permission that saving a reference needs.
* You're adding a credential to a Claude Tag bundle, or replacing a bundle credential's secret.
* One of your organization's self-hosted environments has an Agent Proxy key that isn't revoked or expired.

If you're both on the same form in the same organization, compare your permissions first.